Each month an IT administrator at a logistics company copies figures by hand into a spreadsheet showing who used Claude and what it cost, and he would like a TypeScript script to do it.

The Admin API in the Anthropic TypeScript SDK fits this job from version 0.130.0 (2026-09-30). That release added per-user usage and cost reports to the Admin API analytics. It also added Claude Enterprise analytics, spend limits, and RBAC (role-based access control) groups and roles, along with Plugins and Plugin Marketplaces and the ability to remove a plugin's org-wide installation setting. In the same release, the Organization API endpoints became generally available (GA).

Should his script also need to list spend limits, he needs one version more: the list spend limits endpoint was added in 0.131.0, released the same day, 2026-09-30.